**Q: Does every deployment of the Claude Office add-in through `claude-for-msft-365-install` need Azure admin consent? I assumed so, since it's all Microsoft 365.**

No. In the plugin's setup wizard, Azure admin consent is Step 2, and it is only required when `entra_sso=1`, the setting under which the add-in acquires the user's Entra ID token. The step names two cases. One is Bedrock, where the Entra token serves as the STS web identity. The other is per-user config delivered through extension attributes or a bootstrap endpoint. Keyless Azure AI Foundry sign-in also sets `entra_sso=1` and always needs consent on the Cognitive Services permission.

Without `entra_sso=1`, the wizard skips to Step 3. When consent is needed, Claude reads `${CLAUDE_PLUGIN_ROOT}/commands/consent.md` and follows it.